Free, Pro, Max, and Ultra are the four Claude plans that Anthropic's changelog lists for the combined view of plugins, skills, and connectors. On each of these plans, the old Skills, Connectors, and Plugins tabs gave way to one page. The feature available across those four plans is the Plugins page.